# A conversation about an app that keeps thinking off

Priya and Tom maintain a service on the Claude Messages API that uses a model with preserved thinking (the group includes `claude-fable-5-1`, `claude-mythos-5-1` and `claude-sonnet-5-5`). A stored conversation contains thinking blocks, and the service's current requests have thinking off.

**Tom:** We got a 400 saying "The block is bound to a different conversation". I added `block_binding` with `prefix_mismatch_behavior` set to `"drop_block"`, and now the error ends in `block_binding: Extra inputs are not permitted`.

**Priya:** That one has two possible causes. Either the `thinking-binding-controls-2026-08-01` beta header never got to the API, or thinking is off. We know the second applies to us.

**Tom:** So I switch to `"adaptive"`?

**Priya:** `"drop_block"` does need `"adaptive"`, but that turns thinking on and adds output tokens. With `"disabled"` or `"between_tools"`, take the invalid thinking out yourself. The manual route also fits when you have no way to send the setting, and after someone has removed a secret, personal data or injected text, since dropping leaves the thinking sitting in the stored history.

**Tom:** The message tells me to remove the block. One deletion, then.

**Priya:** One isn't enough. The same error would come back naming the next invalid block. Start at the named block and take out every `thinking` and `redacted_thinking` block from there on.

**Tom:** Any exceptions?

**Priya:** Check whether the history includes `role: "system"` messages or two same-role messages back to back. If it does, clear out all `thinking` and `redacted_thinking` blocks, wherever they are.

**Tom:** And the text and tool blocks?

**Priya:** Everything else stays. Send the request again, and make sure nothing writes the removed blocks back into the history.